"Are we actually getting the discount?" asks the owner of a wedding-planning chatbot, a week after the developer added cheaper retries for Claude refusals. The developer had been guessing by comparing bills from week to week.

No guessing is needed. Fallback credit, the Messages API beta that reduces the cost of retrying a refused request on another model, reports its outcome in the retry's own response. The field to read is `usage.fallback_credit`, and a successful redemption looks like this inside `usage`:

```json
"fallback_credit": { "status": { "type": "redeemed" } }
```

A status type of `redeemed` confirms that the token sent in `fallback_credit_token` was honored. The check belongs on the response to the retry, which is the request that carried the token, and both requests need the `fallback-credit-2026-07-01` beta. Logging this field for each retry answers the owner's question request by request.